The scroll actions get pager-style keys in the detail view of Claude Code's earlier diff viewer, which `/diff` opens outside fullscreen rendering with `cc-plugin-diff` disabled. `scroll:pageUp` (PageUp) and `scroll:pageDown` (PageDown) move half a viewport. `scroll:fullPageUp` (Shift+Space, B) and `scroll:fullPageDown` (Space) move a full viewport. `scroll:top` (G, Home) jumps to the top, and `scroll:bottom` (Shift+G, End) jumps to the bottom. These bindings are part of the `DiffDialog` context, apply only in the detail view, and leave the `Scroll` context defaults unchanged.